# The metrics-review skill in Anthropic's Product Management plugin

Anthropic's GitHub repository anthropics/knowledge-work-plugins contains a Product Management plugin, designed primarily for Cowork, Anthropic's agentic desktop application, and also usable in Claude Code. One of its skills, metrics-review, reviews and analyzes product metrics, identifies trends and surfaces actionable insights. A user invokes it with a time period or a metric focus as the argument:

```
/metrics-review $ARGUMENTS
```

Four situations call for the skill. A team may be running its regular weekly, monthly or quarterly metrics review. It may be investigating a sudden spike or drop. It may want to compare performance against targets, or it may have raw numbers that need to become a scorecard with recommended actions.

Whatever the occasion, the skill directs Claude through the same five steps in order: gather metrics data, organize the metrics, analyze trends, generate the review, and follow up.

The fourth step yields a document in seven parts. It opens with a Summary of two to three sentences covering overall product health, the most notable changes and a key callout. The Metric Scorecard, Trend Analysis, Bright Spots, Areas of Concern, Recommended Actions, and Context and Caveats come after it, in that order.

The fifth step continues past the document. Once the review exists, the skill tells Claude to ask whether any metric needs deeper investigation and to make three offers: a dashboard spec for ongoing monitoring, draft experiment proposals for the areas of concern, and a metrics review template for recurring use.